**Q: If I add a skill to our Claude Tag skills repository, does it only affect the channel where we came up with it?**

Its reach is wider than that. Skills in a Claude Tag skills repository reach every channel under the scope they are attached to, whichever channel prompted them. When the plugin containing the skill is in a bundle, it applies wherever that bundle applies.

Updates travel the same way. Once a change is merged to the default branch and the marketplace syncs, the next thread in any covered channel uses the updated skill. For something that concerns one channel alone, such as a one-off decision it made, use channel memory instead of the repository.